"Any repository on GitHub can get one of these signed tokens, so what stops a stranger's workflow from calling Claude as us?" The question comes from a developer at a board-game marketplace whose GitHub Actions job writes listing blurbs with the Claude API.

The answer on Claude Platform is the federation rule, a part of Workload Identity Federation (WIF). In WIF, a workflow run swaps its GitHub identity token for a short-lived Anthropic access token, and the federation rule determines which runs can authenticate this way. It does so by matching claims, the fields inside the token that describe the run. The `sub` claim encodes the repository and trigger, for example `repo:your-org/your-repo:ref:refs/heads/main`. The rule can match other claims as well, such as `repository_owner` and `ref`.

The marketplace should write its rule so that it matches only the workflow runs that the team intends to trust.